`permission_policy` in Claude Managed Agents takes one of three policies: `always_allow`, `always_ask` or `auto`. They determine, respectively, whether a tool's calls run automatically, wait for your approval, or are evaluated one by one on the server. Policies cover the agent toolset (the built-in tools), MCP toolsets (tools from connected MCP servers) and custom tools. A custom tool is executed by your application, so your application must act on the policy's outcome itself.